`perf_fields` is an optional array of `PerfField` objects at the top level of the hillclimb v2 `state.json` for Claude Platform eval reports. It selects the runtime fields that the report surfaces.

```ts
{ id: string, label?: string, unit?: string }
```

When the array is absent, the renderer falls back to its default set: `cost_usd`, `in_tokens`, `out_tokens`, `web_searches`, `tool_calls` and `latency_s`. Grading text is handled by a different optional field, `metrics_md`, a string containing a free-text rubric in markdown.